**We've been slow to adopt coding agents. Does waiting cost us anything, in Anthropic's view?**

Anthropic's 2026 Agentic Coding Trends Report says it does: the gap between early adopters and late movers in agentic coding is widening. One ability it singles out is scaling human oversight, meaning having people review and steer agent work at greater volume without that review turning into a bottleneck. Organizations that work out how to do this are, in Anthropic's assessment, better positioned to keep quality up while moving faster. The claim is Anthropic's own, drawn from what it was seeing with customers.